**`allowed_hosts` as a gate on session creation**

`allowed_hosts`, the host list of a Claude Managed Agents cloud environment with `limited` networking (beta header `managed-agents-2026-04-01`), has to cover every entry in the `allowed_domains` of an enabled web tool (`web_search` or `web_fetch`). If one entry falls outside it, creating a session fails with a 400 error. A session update that adds such an entry fails in the same way. There are two fixes: put the host into `allowed_hosts`, or take the entry out of `allowed_domains`.